**Q: Moving off a mainframe: what happens to the datasets, transaction systems and batch jobs?**

Anthropic's financial services guide to building autonomous AI agents gives each of the three a destination. It describes Claude agents working with the AWS Mainframe Modernization service to make these changes:

- Datasets are mapped to Amazon S3.
- Legacy transaction systems are converted into containerized microservices.
- Batch jobs are transformed into workflows.

The guide says mainframe-to-cloud transitions accelerate through comprehensive ecosystem analysis. It places this work within code modernization and legacy system migration, next to COBOL translation and knowledge preservation.